`claude-mythos-5-2` is a `model` value in the Claude Messages API that is built for the most demanding cybersecurity and life sciences research, and it is available through verification programs. `claude-mythos-5-1` is for cybersecurity and biology research and is available through trusted access programs. A third Mythos value, `claude-mythos-5`, is likewise described as a model for cybersecurity and biology research.

```json
{
  "model": "claude-mythos-5-2",
  "max_tokens": 1024,
  "messages": [{"role": "user", "content": "Hello, Claude"}]
}
```